**Q: Two Bedrock IDs for Claude Haiku 4.5, one long and one short. Which goes with Converse?**

The long one. Converse and InvokeModel are the APIs of Amazon Bedrock's `bedrock-runtime` endpoint, and that endpoint identifies Claude Haiku 4.5 with a Bedrock-style ID carrying a `global.` prefix, the snapshot date and a version suffix. The short ID is the one Anthropic lists for Amazon Bedrock apart from `bedrock-runtime`.

| Where you call it | Claude Haiku 4.5 model ID |
| :---- | :---- |
| Amazon Bedrock (`bedrock-runtime`: InvokeModel, Converse) | `global.anthropic.claude-haiku-4-5-20251001-v1:0` |
| Amazon Bedrock | `anthropic.claude-haiku-4-5` |

Both strings name the same model, so the choice depends on how your code reaches Bedrock. For Converse or InvokeModel, copy the first row exactly, including the trailing `-v1:0`.